Nobody on a car-rental startup's team stopped the fleet-pricing agent, yet new messages to it fail with a `400` error whose `error.details.error_code` is `agent_paused`. The developer who created the agent hunts through the server's console for an "unpause" button.

The agent is under an automatic pause, set by risk detection on the self-hosted Claude Managed Agents server. Only an administrator can lift that kind of pause, so being the agent's creator isn't enough. The button also has another name: the console calls unpausing **Resume**. An administrator can use it, or send a `POST` to `/v1/agents/{agent_id}/unpause` at `$ANTHROPIC_BASE_URL`; the server API key counts as an administrator.

Lifting the pause may not last, because the next risk check can pause the agent again.